**Questions and answers about self-hosted sandboxes in Claude Managed Agents**

*What does "self-hosted" move onto my machines?*
Tool execution only. When an environment (the configuration template that a session names through `environment_id`) has `config: {type: "self_hosted"}`, `bash` commands, file operations and code run in a container under your control. Anthropic continues to run the agent loop.

*How does work reach my container?*
Through a worker that polls outbound from your infrastructure.

*Can I restrict a self-hosted container with `allowed_hosts`?*
No. That field belongs to the `networking` block, which does not apply to a `self_hosted` environment. Egress from your container is yours to govern.

*Will files and repositories mount the way they do in the cloud?*
Do not assume so. Mounting of `file` and `github_repository` resources behaves differently in a self-hosted sandbox than in a cloud environment.

*My agent depends on memory between sessions. Does that carry over unchanged?*
Persistent cross-session memory comes from resources of `type: "memory_store"`, and a session can attach up to 8 of them. Memory stores are also among the features whose behavior differs in a self-hosted sandbox, so check the self-hosted behavior before you rely on a design that was tested in the cloud.

*I created a session and nothing has run. Does that point to a broken setup?*
Not by itself. In Managed Agents, the act of creating a session neither starts work nor provisions a sandbox. A session created without `initial_events` is merely registered, and the sandbox comes up at the point where the session first needs it.